**Anthropic API default routing: which regions?**

No location configured on our side. Where can requests go?

**Answer:** By default, Anthropic may route customer traffic for its commercial products, such as the Anthropic API and Claude Enterprise, to select countries in the US, Europe, Asia and Australia. That default holds unless something else has been agreed with Anthropic or you have given Anthropic instructions otherwise. Routing and storage are separate matters: wherever among those regions the traffic goes, the data itself is stored in the US. Claude Developer Platform users, and Enterprise Plan users on usage-based billing, can select their traffic routing location.